**Q: Lyrenth says its output is token-efficient, but I assume I have to count tokens myself and compare against the original page to see the savings. Is that right?**

No, the plugin reports that for you. Lyrenth, a plugin in the Claude marketplace, converts a public URL into an AIDocument, its name for clean Markdown plus the page's title, description and structure, with navigation and boilerplate removed. Each read carries a provenance header, and that header shows two things: the token count, and how much smaller the result is than the raw page. Because the header comes with every read, you can see the size of the cleaned document and the reduction from the original page each time Lyrenth fetches one.